Project-specific warnings, developer environment setup, repository conventions, testing instructions, code style guidelines, core utilities and common bash commands can all be recorded in one place for Claude Code. No particular format is mandated for that record. Anthropic's advice, from its guide of November 25, 2025, is brevity and readability, because people and Claude alike need to grasp it fast. The file in question is CLAUDE.md.